Personal Finance in Claude, in beta on Pro, Max, and Ultra plans in the US only, can show figures that differ from the bank's. Balances can be a day or two old. An account linked through two logins may be counted twice. While Claude can't read a bank, the page's spending figures leave that bank out, so a budget can show more money left than the user has. Claude is AI and can make mistakes, so check important figures against the bank's own app or statements.